After editing a module, an engineering lead in Claude Managed Agents (beta) has two specialists to inform, and they need different things. Someone looking for race conditions must know which files changed and which invariants have to hold. Someone writing tests must know the module path, which behavior to pin down and which command runs the tests. Neither specialist can read the lead's conversation, since each works in a separate thread. The lead therefore writes a distinct, self-contained brief for the concurrency reviewer and another for the test writer.